**Product wants a "make this shorter" box and a follow-up chat under our Claude meeting recaps. Today we write all the instructions. Does anything change?**

The classification can change. A meeting recap is a non-promptable offering on Claude Platform, for the reason of limited instructions, if only you write the instructions and end customers can't add to or change them. In that version they hold a meeting and get a summary. It is promptable if end customers can get open-ended output by tailoring the instructions in their own words, prompting edits to the recap, or opening a chat. A box for typed edit requests and a follow-up chat are two of those three routes, so either one makes the recap promptable if it yields open-ended output.